**Briefing: Anthropic and Accenture on taking enterprise AI past the pilot**

On September 14, 2026, Anthropic published "Deploying AI from pilot to production", an article filed under the Perspectives category and associated with the Claude Enterprise product. It introduces a guide written with Accenture that shares seven considerations for taking enterprise AI from pilot to production, along with the decisions leadership needs to make to get there.

*The problem.* Anthropic opens with the claim that a successful AI pilot doesn't guarantee successful deployment to the rest of an organization. In support, it cites Accenture's Pulse of Change report (July 2026), in which only 23% of C-suite leaders reported having achieved sustained, enterprise-wide impact with AI initiatives.

*The explanation.* "Pilots are designed for success," the article argues. Their teams are handpicked, often selected for enthusiasm and capability, and they work on a defined scope with clear timelines. Their budgets are often protected and insulated from normal organizational dynamics. For these reasons, Anthropic says, pilots are unrepresentative of the conditions under which AI programs run in production.

*The audience and the evidence.* Anthropic describes the guide as a practical blueprint, put together with Accenture to help CIOs (chief information officers) and technical leaders get AI programs from pilot into production. Each company contributed a body of experience. Anthropic drew on what it had observed in enterprise deployments built on Claude, and Accenture drew on what it had seen in the implementations it guided across industries and geographies.